**Finding which Slack channels are set up for Claude Tag**

To see which channels in a single Slack workspace have been set up for Claude Tag, an organization can request a list sorted by `created_at`, most recent first. The complete roster of a workspace's channels lives in Slack, so channels that are not set up are left out. A 404 comes back for a workspace owned only through a Slack Enterprise Grid for as long as it is not set up. The endpoint that does this in Anthropic's beta Organization API is List Slack Channels:

```
GET /v1/organizations/claude_tag/slack_channels
```